The preserved-thinking check, which some Claude models run against the conversation as sent, leaves two valid ways to reduce history on the client side of a Claude API application. The first is a compaction that replays nothing earlier: the client sends one summary message in place of the prior turns. The second is a prune of earlier tool results after which the client drops every later thinking block. The second option costs the reasoning those blocks held.